To keep test runs moving, the author of a Claude-powered chess-commentary tool wrapped each API call in a loop that catches any error and tries again immediately. Under load, the run got expensive, and one brief rate limit brought the whole batch down.

Zero-delay retries behave this way in an eval runner: they multiply cost invisibly under rate limits and can turn one transient 429 into a torn-down batch. For 429 and overloaded errors, three changes fix the loop:

1. Back off between attempts, with jitter (random variation in the wait).
2. Cap the number of attempts.
3. Record the retry count with the attempt.

The third change makes retries visible. Attempts run versus attempts scored then appears in the eval's own data, so the author does not have to discover the gap from the bill.